**The `open_telemetry:` option of `Anthropic::Client.new`**

`open_telemetry:` is the constructor option that configures OpenTelemetry tracing on an Anthropic Ruby SDK client for the Claude API. It accepts a hash. Among its keys are `tracer_provider:`, which takes an OpenTelemetry tracer provider such as `OpenTelemetry.tracer_provider`, and `traces:`, a nested hash that holds trace settings such as `content_mode:`.

```ruby
client = Anthropic::Client.new(
  open_telemetry: {
    tracer_provider: OpenTelemetry.tracer_provider,
    traces: {content_mode: :content}
  }
)
```